A brand manager at an investment bank signs off on the look of client presentations. She receives a filled-in deck whose body text is white on a bright background, and she asks which house-style checks an automated fill is meant to run.

The pitch-deck skill in Anthropic's anthropics/financial-services repository populates PowerPoint pitch templates and includes a Template Compliance part in its Final Quality Checklist. Before delivery, Claude is to confirm that formatting matches the template's style in colors and fonts, that the logo is present and correctly positioned, and that production formatting is applied. Production formatting means dark text on a light background for main content.

Her deck fails that last check. The skill treats light text on bright body backgrounds as inherited placeholder formatting that is hard to read. It suggests dark text, typically #000000 or #333333, on white or light backgrounds, while headers and accent areas may use brand colors.